**Five readers, five summaries: audiences in the stakeholder-summary skill**

A business stakeholder reading about a contract wants a two-minute answer to "can I sign this and what do I need to know," not a legal memo. The stakeholder-summary skill in the commercial-legal plugin of Anthropic's claude-for-legal GitHub repository exists to produce that answer from a completed review, and it holds that different audiences need different summaries. It compares five of them.

| Audience | Cares about | Doesn't care about |
|---|---|---|
| Procurement | Price, renewal mechanics, approval routing | Liability cap structure |
| Department head (budget owner) | Whether their team can use it, what happens if it breaks, cost | Indemnity scope |
| Finance | Total cost of ownership, renewal price risk, off-balance-sheet commitments | Governing law |
| Security / IT | Data handling, subprocessors, SOC 2, where data lives | Everything else |
| Executive sponsor | Whether the deal will embarrass the company, whether legal is a blocker | Details |

Money appears in three rows under three descriptions: price for procurement, cost for the department head, and total cost of ownership for finance. Renewal appears twice, as mechanics for procurement and as price risk for finance. Security and IT have the broadest exclusion, since everything beyond their four topics is marked as of no interest.

To learn which reader applies, the skill tells Claude to open `~/.claude/plugins/config/claude-for-legal/commercial-legal/CLAUDE.md` and read `## House style`, which says who reads stakeholder summaries and how long they should be. Where that is unspecified, the default reader is procurement or a department head, the length is two paragraphs at most, and legal terms of art are left out. If context does not make the reader obvious, Claude is to ask who the summary is for.